Before an application moves to Claude Platform on AWS, its dependencies can be checked against several unsupported capabilities. Does it call OpenAI-compatible API endpoints? Does it use fast mode, linked billing (beta) or workload authorization grants (beta)? None of these is currently available on the platform. Does it rely on an MCP server that isn't exposed over the public internet? Only publicly exposed MCP servers are supported, because MCP tunnels aren't offered on Claude Platform on AWS.